**`cache_control` beside `model` and `max_tokens`**

`cache_control={"type": "ephemeral"}` can be written once at the top level of `client.messages.create(...)` in the Anthropic Python SDK, next to `model` and `max_tokens`. Placed there, it enables automatic prompt caching, which caches the last cacheable block of the request. No caching option on the Claude API is simpler. A typical use is a large document, around 50KB for example, passed as `system`:

```python
response = client.messages.create(
    model="claude-opus-5-6",
    max_tokens=16000,
    cache_control={"type": "ephemeral"},
    system=large_document_text,
    messages=[{"role": "user", "content": "Summarize the key points"}]
)
```